Hana copied her company's token script into each engineer's home folder on their Macs, and now Claude Code in the terminal won't run it.

Her organization manages Claude Code from the Enterprise Admin Console, where the script is the **Helper script** on the **Connection** page; the same rule covers the **OTLP headers helper script** on the **Telemetry & updates** page. On macOS and Linux, Claude Code runs either one only when the developer's account has no way to change the script, the interpreter on its `#!` line, any file that an argument names, and every folder above those files. A home folder fails that test.

Hana moves the script to a location where all of these are, for example, owned by root with mode `755`. Starting Claude Code as root isn't a workaround, because the script doesn't run when Claude Code runs as root.